**Delegating Claude Tag administration on the Enterprise plan**

On the Enterprise plan, an organization can let a member run Claude Tag's access setup without making that member an Owner. The work covers editing workspace and channel settings, managing bundles (the named sets of access Claude uses for one kind of work), and deciding where those bundles apply. It requires a custom role containing the **Claude Tag Admin** permission, and the member who holds it is a Claude Tag admin.